Managing Claude in the Google Cloud console, with no Anthropic organization in the picture, is how Claude Models on Google Cloud (Google managed) works. If instead your project has a new Anthropic organization, and you go from the Google Cloud console to the Claude Console at `platform.claude.com` to manage things, you are on Claude Models on Google Cloud (Anthropic managed), the only one of the two with such an organization.